**competitive-analysis skill (Market Researcher plugin)**

The `competitive-analysis` skill belongs to the Market Researcher agent plugin in Anthropic's GitHub repository anthropics/financial-services. Its instructions are in the file `plugins/agent-plugins/market-researcher/skills/competitive-analysis/SKILL.md`. The skill describes itself as a framework for building competitive landscape decks, and it names four kinds of content that such a deck covers: market positioning, competitor deep-dives, comparative analysis and strategic synthesis. The body of the file carries the heading "Competitive Landscape Mapping".